Strict tool use is the better choice over a non-strict Claude API tool definition in four cases: the tool is complex and has nested properties, function calls have to be type-safe, tool parameters need validating, or the tool is part of an agentic workflow. The last case follows from a requirement of reliable agentic systems, which is guaranteed schema conformance. A developer opts in by setting `strict: true` on the tool, and the type-safety guarantee holds for responses that end with the stop reason `tool_use`.